Two franchise brands share one job-posting editor, and each brand has its own Claude API workspace. To save a round trip, the developer fetches one short-lived token at startup and plans to reuse it for whichever brand is editing.

That plan conflicts with how Workload Identity Federation mints tokens. The exchange, which trades an identity provider's JWT for an Anthropic access token, scopes the result to the workspace that `ANTHROPIC_WORKSPACE_ID` names when the Anthropic SDK performs it. Switching workspaces requires a new exchange, so changing the variable afterwards does not move a token that already exists.

The editor needs one exchange per brand, each with its own `wrkspc_...` ID:

```bash
export ANTHROPIC_WORKSPACE_ID="wrkspc_..."
```

Because the federation rule here is enabled for more than one workspace, the workspace ID is required in every exchange.